Priya builds an agent that files bug reports for a mobile games studio, and the issue tracker's token has been sitting in a shared text file. She wants the token stored on the Claude Platform side instead, in a vault her team already has.

The Claude API's beta vaults endpoints cover this. A vault holds credentials, and she adds one with `POST /v1/vaults/{vault_id}/credentials`, replacing the `vault_id` path parameter with the identifier of the vault that should receive it. Three headers are optional: `anthropic-version`, `anthropic-beta` and `anthropic-workspace-id`.

```http
POST /v1/vaults/{vault_id}/credentials

{
  "auth": {
    "type": "static_bearer",
    "token": "TRACKER_TOKEN",
    "mcp_server_url": "https://mcp.example.com"
  }
}
```

The response describes the stored credential, with an `id` of the form `vcrd_...`. Sensitive fields are never returned in responses.